**The `examples/` directory of anthropic-sdk-ruby**

The `examples/` directory in anthropics/anthropic-sdk-ruby, the repository of the Anthropic SDK for Ruby, holds files that the SDK's code generator does not modify, so they can be freely edited or added to. CONTRIBUTING.md shows an example script opening with these lines:

```ruby
#!/usr/bin/env ruby
# frozen_string_literal: true

require_relative "../lib/anthropic"

# ...
```

The file is then marked executable and run against the API:

```bash
$ chmod +x './examples/<your-example>.rb'

# run the example against your api
$ ruby './examples/<your-example>.rb'
```